**`predefined_agents` entries: `self` versus a listed agent**

`predefined_agents`, the list inside `subagents` for a Claude Managed Agents (beta) multiagent session, has two kinds of entry that treat `web_search` and `web_fetch` settings differently. One kind looks like this:

```json
{"type": "self"}
```

It brings no web settings and follows whatever the session's agent currently has. The other kind is a listed agent, whose own `allowed_domains` and `blocked_domains` remain as its definition set them at session creation. The session agent's current lists bind that agent in addition.